Priya runs a small recruiting agency and is building an assistant on the Claude API that helps her staff prepare candidate shortlists. Her first plan was to write a custom wrapper for every outside service the assistant should reach. Before starting, she wondered whether any vendor had already made its service reachable by Claude.

Several companies have deployed remote MCP servers for this purpose. A remote MCP server is a server that a company runs to give remote access to services and tools through the MCP protocol. Developers connect Claude to these servers by using the Anthropic MCP connector API.

Priya's next move is to check whether a vendor she uses has deployed such a server. If one has, she reads that server's documentation, gets the authentication credentials it requires, and follows the company's connection instructions.